**Q: Atlar says it handles investments too, so I'd expect its Claude connector to have tools for holdings and portfolios. Does it, and what else is nearby in the tool list?**

It does. The Atlar connector for Claude, which queries live data in the Atlar treasury platform, includes `query_holdings`, `query_holding_activities` and `query_portfolios`. Investments are one of the areas that Atlar's listing in the Claude marketplace says the platform unifies, along with cash management, payments, forecasting and bank reconciliation. Five more tools with the `query_` prefix are worth knowing: `query_scenarios`, `query_entities`, `query_external_accounts`, `query_third_parties` and `query_roles`.